**Q: Okay, weird one. I was logging messages from my Claude Agent SDK app and saw the agent calling a tool named `StructuredOutput`. I never wrote that tool! Is something injecting it?**

Claude Code adds it, and it is expected. Whenever you ask for structured output by setting `outputFormat` in the TypeScript SDK or `output_format` in the Python SDK, Claude Code puts a tool called `StructuredOutput` into the session. The agent calls that tool to hand back its answer in the shape of your JSON Schema, so the call appears in your message stream even though your code never defined it.

You don't need to define the tool yourself. Take the validated data from `structured_output` on the result message, and skip calls with this name if your app displays or logs tool activity.